Lena analyzes customer surveys. Her generator yields the instruction first and then each survey comment as a separate item, and Claude's reply arrives before the comments have all been sent.

That is how streaming input behaves with `ClaudeSDKClient.query()` in the Python Agent SDK. Given an async iterable, Claude Code starts responding to the first yielded message as soon as it arrives, without waiting for the iterable to finish. `receive_response()` then stops at the `ResultMessage` that ends that response. Lena should put everything Claude needs before answering into one message, and pair each `query()` call with its own `receive_response()` loop:

```python
import asyncio
from claude_agent_sdk import ClaudeSDKClient


async def message_stream():
    comments = ["Slow delivery", "Friendly staff", "Confusing invoice"]
    yield {
        "type": "user",
        "message": {
            "role": "user",
            "content": "Summarize these comments: " + "; ".join(comments),
        },
    }


async def main():
    async with ClaudeSDKClient() as client:
        await client.query(message_stream())
        async for message in client.receive_response():
            print(message)

        await client.query("Which complaint should we fix first?")
        async for message in client.receive_response():
            print(message)


asyncio.run(main())
```